Two requests can sound like work for Claude Enterprise's beta project tags, which label claude.ai projects so that usage and cost can be classified, yet each belongs elsewhere. "Give every member a spend limit" is handled by the Spend Limits API. "Change Claude's settings in Slack" has no connection to project labels, and despite the similar name, the tool for it is the Claude Tag API.